"The Inner Loop" and "The Outer Loop" are two consecutive parts of the Claude Academy course "AI Fluency for creative work". The Inner Loop comes first and has the lesson "Description and Discernment". The Outer Loop follows with the lesson "Delegation and Diligence". Both parts come after the lesson on The 4D Framework and before the part titled "Putting it all together".